**Q: I keep seeing "Catalyst by Zoho" when I browse Claude plugins. Is that a Zoho product, or just something a third party built for Claude?**

The name refers to two related things. Catalyst by Zoho is a full-stack serverless cloud platform. The entry you see in the Claude plugin marketplace, which carries the same name, is that platform's plugin for Claude Code. Its listing describes it as the "Official Claude Code plugin for Catalyst by Zoho — full-stack serverless cloud platform." So the listing presents it as the official plugin for the platform, and the shared name is why the two are easy to confuse: one is the cloud platform itself, and the other is the Claude Code plugin that goes with it.